A video studio's production assistant starts renders that take minutes. The application uses async tools on the Claude Messages API: it answers `render_clip` with `status: "running"` and later sends a second `tool_result` for the same call, known as a late result. One render finishes just as a response arrives with `stop_reason` set to `pause_turn` and a `server_tool_use` block that has no result yet. The developer's loop wants to attach the render's outcome immediately.

The outcome should wait. For a paused response with an unfinished `server_tool_use` or `mcp_tool_use` call, the application adds the response to `messages` and sends the request with no `user` message after it. The API then runs the unfinished call. The application keeps the finished render's output and sends it after the next response that isn't paused. If the next response is also paused, the late result keeps waiting.